# Code review: a cleanup script that calls the Claude API's Remove User endpoint

A teammate submitted a shell script that removes a departing member from the organization through the Claude API. Its core is this request, after which the script logs the `id` field of the JSON response:

```bash
curl https://api.anthropic.com/v1/organizations/users/$USER_ID \
    -X DELETE \
    -H 'anthropic-version: 2026-10-21' \
    -H "Authorization: Bearer $ANTHROPIC_API_KEY"
```

**The request: approved.** The method is `DELETE`, the URL ends in the user's ID, and the API key is passed as `Authorization: Bearer $ANTHROPIC_API_KEY`. That is the right shape for Remove User.

**The version header: fine as written.** The author asked whether the `anthropic-version` line is required. On this endpoint `anthropic-version` is an optional string header, so the line is allowed but not mandatory. Keeping `2026-10-21` there needs no change.

**Logging `id`: change requested.** In the Remove User response, `id` holds the ID of the User, but the field is deprecated. The replacement is `user_id`. Switching loses nothing, since `id` always has the same value as `user_id`. Please log `user_id`.

**Checking the result: suggestion.** A successful response is an object with three fields: `type`, `user_id` and the deprecated `id`. The `type` field gives the deleted object type, and for Users its value is always `"user_deleted"`. The script could confirm that value before it writes the log entry saying the member was removed.